**Decision guide: the Claude Compliance API or a neighboring feature**

Four features overlap with the Compliance API, Anthropic's programmatic interface for auditing an organization's Claude activity. The right one depends on what you need back and when.

*An owner wants a file of organization events.* The audit log export fits. It is a separate feature in claude.ai, on the Data and privacy page under Organization settings, where owners and primary owners download a CSV. Its lookback window is capped, CSV is the only delivery, and chat, file, and project content is out of reach. Anything ongoing and programmatic should standardize on the Compliance API.

*IT, FinOps, or a platform team wants usage and cost totals.* Pick one of the two analytics APIs, the Claude Enterprise Analytics API or the Claude Code Analytics API. They return aggregated figures. The Compliance API returns per-event records and serves security, legal, and compliance teams.

*You want telemetry while activity is happening.* Cowork's OpenTelemetry logging and Claude Code monitoring stream per-event data, including token, cost, and host metadata, to a collector that you run. The Compliance API works on request: Anthropic returns retained per-session transcripts, and your existing Compliance Access Key is the credential.

*A prompt must be stoppable before inference.* Inference hooks do this. They sit inline, so your organization's AI security server gets each governed prompt before inference and can deny it in real time. The Compliance API retrieves records after the fact, but what it returns is richer, including organization settings and full non-text files.